**Q: I'm about to run the project-artifact plugin on my PRs for the very first time and I haven't configured anything. How will Claude know which repo and whose PRs to look at?**

It falls back on your environment. The project-artifact skill normally has Claude read the repos, author and branch prefix from the project's config. When there is no config yet, as on a first build, Claude uses the repository of the current working directory, takes the current `gh` user as the author, and picks whatever branch prefix the project's branches actually use. Those values are then recorded in the config. In both cases the skill tells Claude to pull PR state live every time.